**Glossary: the vocabulary of history-shrinking breaks in preserved thinking (Claude API)**

**Prefix check.** When a `thinking` block is replayed to a model that runs the check, such as Claude Fable 5.1, the Claude API verifies through the block's `signature` that the conversation before the block is unchanged. A failure is a prefix break.

**`pattern` and `kind`.** Each break is named by a `pattern` word with a `kind` beside it. The API's diagnosis header and the `prefix_diff.py` script share one set of pattern words.

**Attribution line.** The line in which `prefix_diff.py` states what changed between two requests.

**Scan lead.** A heuristic pointer, reported by `prefix_diff.py --scan`, to code that probably causes a break. It is a lead to investigate, and it proves nothing alone.

**`rolling_truncation`** (`blocks_removed`). The oldest turns were dropped whole. Attribution: `messages[0..k] removed`. Typical Python: `messages[-N:]`, keep-last logic, a window-size setting.

**`tail_kept`** (`blocks_removed`). A run of older turns is gone, while the first message and the newest turns remain verbatim. Attribution: `messages[i..j] removed`, with `messages[0]` intact. Typical Python: `summarize(messages[:-k])` joined to `messages[-k:]`. Keep-first truncation lands here too, and so does a summary that the conversation record can't see.

**`compaction_summary`** (`blocks_replaced`). A shorter summary stands where the older turns were, and the tail is intact. Attribution: `messages[i..j] replaced by 1 message(s)`. The code behind it looks the same as for `tail_kept`.

**`unknown` with `kind=blocks_replaced`.** A third label that summary-plus-tail compaction can receive. The header's word depends on how much was removed, so one function can be reported as `tail_kept` on one conversation, `compaction_summary` on another and `unknown` on a third. To recognize this cause, read the kind (`blocks_removed` or `blocks_replaced`) together with the attribution lines.